**Code review: a Python helper that builds Claude system card links**

A teammate's internal model catalog links each Claude model to its system card, Anthropic's detailed document on that model. The pull request adds this Python function:

```python
def system_card_url(line, version):
    v = version.replace(".", "-")
    return f"https://www.anthropic.com/claude-{line}-{v}-system-card"
```

**What works.** The call `system_card_url("opus", "4.8")` returns https://www.anthropic.com/claude-opus-4-8-system-card, which is correct. Claude Opus 4.7, 4.6, 4.5 and 4.1 have individual cards with addresses of the same shape. The pattern also fits the individual cards for Claude Sonnet 4.6, Claude Sonnet 4.5 and Claude Haiku 4.5, such as https://www.anthropic.com/claude-haiku-4-5-system-card.

**Problem 1: Claude Sonnet 3.7.** The function places the line name first, but this card's address reverses the order, with the version ahead of "sonnet".

**Problem 2: version 5.5.** Claude Opus 5.5 matches the template (https://www.anthropic.com/claude-opus-5-5-system-card). The separate cards for Claude Haiku 5.5 and Claude Sonnet 5.5 do not, since their paths begin with `/document/`.

**Requested change.** Store published addresses and look them up, starting with these mismatches:

```python
SYSTEM_CARDS = {
    "Claude Sonnet 3.7": "https://www.anthropic.com/claude-3-7-sonnet-system-card",
    "Claude Haiku 5.5": "https://www.anthropic.com/document/claude-haiku-5-5-system-card",
    "Claude Sonnet 5.5": "https://www.anthropic.com/document/claude-sonnet-5-5-system-card",
}
```

An explicit table also lets several models point to one address when they share a card.